# Reusing containers, shaping output and describing a Claude batch request

Three separate needs map to three optional parameters in a Claude Message Batch request. To reuse a container across requests, pass its identifier in `container`. Options for the model's output, the output format among them, go in `output_config`. Descriptive information about the request itself is supplied as an object in `metadata`. All three sit inside `params`, the object of Messages API creation parameters for that individual request.